Running a managed-agent session's tools on Cloudflare without any container is what the `cloudflare-worker` demo in anthropics/claude-quickstarts shows. A Durable Object in `src/runner.ts` serves as the per-session runner and calls `client.beta.sessions.events.toolRunner()` from the TypeScript SDK, with the tools operating on a fake filesystem kept inside the isolate (`src/tools.ts`). Its overall flow, webhook → drain the queue → per-session runner, matches the sibling `cloudflare-containers` demo. The full path is `managed-agents/self-hosted-sandboxes/cloudflare-worker/`.